**Looking up a bucket after a storage webhook arrives**

A handler for Claude API organization webhooks (beta) that learns a customer-owned storage bucket failed or recovered has two jobs, in order. It acknowledges the delivery with `2xx`, and then it fetches the bucket's record. The bucket's ID comes from `data.id` in the `external_storage.failed` or `external_storage.recovered` payload. The lookup accepts an `org:admin` token or an Admin API key, and it needs `efs-2026-10-01` in the `anthropic-beta` header. The Admin API call that does this is:

```http
GET /v1/organizations/external_storage/{external_storage_id}
anthropic-beta: efs-2026-10-01
```